Claude Fable models (Fable 5.2, Fable 5.1, and Fable 5) can be reached from eight products: Claude on the web, Claude Mobile, Claude Desktop, Claude Cowork, Claude Code, Claude Design, Claude for Microsoft 365, and Claude Tag. They are not available on the Free plan. Two products carry version requirements: Claude Cowork needs the latest Claude Desktop, and Claude Code needs a minimum version for each Fable model.